Oluwaseun, an administrator at a media company, pasted a Project identifier into managed settings and accidentally cut off its last characters. A developer with a correct value in `~/.claude/settings.json` expected Claude Code to fall back to hers, but her usage went to the company-wide default instead.

That is how Claude Code treats the `attributionProject` key, which names the claude.ai Project for usage reports. Among settings files, only the highest-precedence one that sets the key is used. When its value isn't a valid Project ID, Claude Code skips the lower-precedence files and goes directly to the organization default, which comes from the managed setting `attributionProjectPolicy`.

A good value in a lower file therefore can't make up for a bad one above it. Oluwaseun has to correct the managed value by copying the part of the Project's address after `/project/` and before any question mark.